**Brand-new session, empty sandbox, no `src` folder yet. Will mounting to `/src/main.py` fail?**

It will not fail for lack of the folder. Claude Managed Agents (beta) creates parent directories automatically when it mounts a file in a session's sandbox, so no setup step is needed first. This Python `resources` list can be passed at session creation as it stands:

```python
resources = [
    {"type": "file", "file_id": "file_ghi789", "mount_path": "/src/main.py"},
]
```

Because `mount_path` is rooted under the session's uploads directory, the file ends up at `/mnt/session/uploads/src/main.py`, with `src` made for you. Keep the path absolute, with a leading `/`. Mounted files are read-only copies, and a session supports a maximum of 500 files. On Amazon Bedrock, sessions get files without the Files API.